**Q: Where does the session-report skill for Claude Code get its numbers? Does it come with a script?**

It does. The session-report skill, in Anthropic's `anthropics/claude-plugins-official` repository, ships with a bundled analyzer named `analyze-sessions.mjs`. That script sits in the same directory as the skill's `SKILL.md`, and the skill tells Claude to run it by its absolute path:

```sh
node <skill-dir>/analyze-sessions.mjs --json --since 7d > /tmp/session-report.json
```

Here `<skill-dir>` stands for the directory that holds `SKILL.md`. The command writes the analyzer's JSON output for the last 7 days to `/tmp/session-report.json`, and that JSON is the data behind the HTML usage report.